**I pointed Claude Code at a model ID it doesn't know about. How big a window does it think I have?**

As of Claude Code 2.1.323, an unrecognized model ID is assumed to have a 1M context window, where earlier it was assumed to have 200K. If you want compaction to happen sooner, use `/autocompact`. If you want the old 200K assumption back, set `CLAUDE_CODE_DISABLE_1M_CONTEXT=1`. The second option matters most for sessions on other vendors' models whose real window is smaller: once such a session fills, it can fail every turn until you run `/clear`. The changelog's advice is to set `CLAUDE_CODE_DISABLE_1M_CONTEXT=1` before the session fills.